The `type` field of the Claude API's `thinking` parameter decides how a request obtains interleaved thinking, which is thinking between tool calls. With `thinking: {"type": "adaptive"}`, interleaving is automatic and nothing more has to be sent. With the legacy form, `thinking: {"type": "enabled", "budget_tokens": N}`, the request must also carry the `interleaved-thinking-2025-05-14` beta header. That header works on Claude Sonnet 4.6 (where it is deprecated), Claude Opus 4.5, Claude Sonnet 4.5 and Claude Haiku 4.5. Claude 4.7 and later models reject the legacy form with a 400 error.